**Getting the benefit of a thread back during a run of fallbacks**

Short continue requests disappear on a Claude API message thread (beta) for as long as a fallback model does the answering, since none of its turns are stored and the SDK thread helper must create anew with the full history each time. There are two ways out. One is to wait until the model you asked for replies, after which the helper resumes continuing. The other is to build a new thread on the fallback `model`, omitting `fallbacks`, from `thread.params` (C#, Go: `thread.Params`; Java: `thread.params()`; PHP: `$thread->params()`).